A crash report lands on Mei's desk. Her Model Context Protocol (MCP) server, which summarizes warehouse inventory, asks the connected client for model completions and reads the text from each reply. It worked for weeks, then failed on a reply that held a list where her code expected one object.

Both shapes are valid. The client answers a `sampling/createMessage` request with a `CreateMessageResult`, whose `content` field is either one `SamplingMessageContentBlock` or an array of them:

```ts
content: SamplingMessageContentBlock | SamplingMessageContentBlock[];
```

Mei's parser has to check which form arrived and handle each. The `content`, `role` and `_meta` fields are inherited from `SamplingMessage`, the type that describes a message issued to or received from an LLM API and that also fills the request's `messages` list. `CreateMessageResult` is deprecated as of protocol version 2026-07-28 (SEP-2577) and remains for at least twelve months.